Zero data retention, HIPAA readiness and a customer-managed encryption key are examples of data settings on a Claude Console organization. An organization with a setting of this kind can't submit connectors for review in the Console. The restriction concerns sign-up from your connector, the beta feature in which a dialog box in Claude offers **Continue with Claude** to people who add your connector. The three settings are examples, so the list isn't necessarily complete.